A designer on her agency's Team plan went to link her Gmail and calendar to Claude and found she could not, although a friend with an individual paid subscription had done it easily. The difference comes from how Anthropic rolled out the Google Workspace integration. As of April 15, 2025, it was available in beta to all paid users in profile settings. Team and Enterprise plans had an extra condition: an admin had to enable Google Workspace access domain-wide before individual users could connect their accounts. The designer's fix was to ask her agency's admin to turn on that access, then connect her own account from profile settings.